Priya has written a proposal for the Model Context Protocol (MCP) as loose notes and doesn't know what belongs at the top of the file before she opens a pull request. MCP proposals are called SEPs, and SEP-1850 (PR-Based SEP Workflow, created 2025-11-20) fixes how each one opens: a title heading followed by six header fields.

```markdown
# SEP-{NUMBER}: {Title}

- **Status**: Draft | In-Review | Accepted | Rejected | Withdrawn | Final | Superseded | Dormant
- **Type**: Standards Track | Informational | Process
- **Created**: YYYY-MM-DD
- **Author(s)**: Name <email> (@github-username)
- **Sponsor**: @github-username (or "None" if seeking sponsor)
- **PR**: https://github.com/modelcontextprotocol/specification/pull/{NUMBER}
```

She writes the creation date in year-month-day order and lists herself with name, email address and GitHub handle. SEP-1850 has Final status and is kept as a historical record of the design as accepted, so changes made after finalization don't appear in it.